**Q: Our plugin's command folder has become crowded, and some of the commands are meant for admins only. When is it worth splitting them up?**

For Claude Code plugins, the component-patterns reference in the plugin-structure skill (part of Anthropic's plugin-dev plugin) recommends a categorized structure, meaning multiple directories for different command types. It suggests this layout for 15+ commands, clear functional categories, or different permission levels.

In the reference's example, `commands/` holds core commands (`build.md`, `test.md`), `admin-commands/` holds administrative ones (`configure.md`, `manage.md`), and `workflow-commands/` holds workflow automation (`review.md`, `deploy.md`).

Three advantages are listed: the commands are organized by purpose, they are easier to maintain, and access can be restricted by directory. The last one relates to your admin case. The directories are listed in the manifest's `commands` array.